**I'm new to MCP and about to start my first implementation. A feature I like is marked Deprecated, but it's clearly still in the spec. Can I use it?**

You should not adopt it. In the Model Context Protocol (MCP) specification, Deprecated means that the feature remains in the specification for now but is scheduled for removal. The expectation depends on where you stand: new implementations should not adopt the feature, while existing implementations that already use it should migrate before its earliest removal date.

A Deprecated feature comes with a documented migration path, or with an explicit statement in its deprecation proposal that none is required. Since you are starting fresh, look at that migration path and build without the Deprecated feature.